A dream's inputs, one memory store and 1 to 100 past sessions, are never deleted or modified by the dream. They are also not locked while this research-preview Claude Managed Agents job is `pending` or `running`. The 400 response that blocks archiving during that period guards the dream itself and not its stores. If the input memory store is archived or deleted mid-run, the dream fails with `input_memory_store_unavailable`. If an input session is deleted, it fails with `input_session_unavailable`.